**Q: I don't want a giant to-do list after an account review, just the stuff I can realistically finish by Friday. How should I ask Claude Cowork for next steps?**

Say how many items you want. In an account health prompt for Claude Cowork, a phrase such as "two actions I should take this week" sets both the count and the time frame. That keeps the output to what you'll actually do before Friday, rather than a backlog of everything that could help the account. The number in the prompt is what limits the list, so state it explicitly.